**`commentCreate`, `commentUpdate` and `commentDelete`**

`commentCreate` posts a comment through the Linear GraphQL API. Its input has `issueId`, a `body` written in Markdown, and `parentId`, which is used for threaded replies. The linear-api skill's reference in anthropics/claude-tag-plugins lists two companion mutations: `commentUpdate` edits a comment by taking its `id` and a `body`, and `commentDelete` deletes it.

```graphql
commentCreate(input: {issueId, body, parentId})
commentUpdate(id, input: {body})
commentDelete(id)
```